Engineering work on identifying end customers in Claude traffic doesn't have to wait for a ZDR agreement. A team preparing to offer zero data retention (ZDR) to its business customers might still be discussing the terms with Anthropic. In the meantime, that team is free to set up user profiles and attach each user profile ID to requests, since Claude Platform allows both without the ZDR terms. The terms are a requirement for offering ZDR in promptable offerings, along with an eligibility check of each end customer.